**Summary Indexed Documents**

Summary Indexed Documents is an approach to retrieval-augmented generation (RAG) described in the Claude Cookbook guide "Summarization with Claude". It operates at the document level and joins three techniques: summarizing each document, scoring how relevant each summary is to the query, and optionally reranking the results. The outcome is a set of relevant information retrieved and presented to a language model. The guide says the method excels when documents are large or when precise information retrieval is crucial.